**I've got a big backlog of prompts to measure. Will counting them all run up a bill or hit a ceiling?**

There is no bill: token counting on the Claude API is free. There is a ceiling, though, expressed in requests per minute (RPM) and set by your usage tier:

| Usage tier | Token counting RPM |
| --- | --- |
| Start | 5,000 |
| Build | 10,000 |
| Scale | 20,000 |

On the Build tier, for example, 30,000 count requests need at least three minutes, so pace the job to match. If your tier's allowance is too low, you can request higher limits. These limits are independent of the ones for message creation, so the counting job won't consume your Messages API allowance.